**Q: We're bumping into rate limits on Claude Platform on AWS. Is AWS the one in charge of those? And could Bedrock serve as a fallback?**

Anthropic manages rate limits and quotas on Claude Platform on AWS. AWS manages them only for Amazon Bedrock, on both `bedrock-mantle` and `bedrock-runtime`.

A fallback is possible. Claude Platform on AWS has its own capacity pool, separate from Amazon Bedrock's and from the first-party Claude API's, and you can run workloads on more than one of these platforms and fail over between them. Plan for the differences when you do: Bedrock has its own base URLs and SDK clients, and its feature availability follows the Amazon Bedrock release schedule.